`client.beta.messages.create` in the Anthropic Python SDK can combine a cached system prompt with threshold compaction, the beta that summarizes older context at a token trigger. The call passes the `compact-2026-01-12` beta, a `system` list whose text block carries `cache_control`, and the `compact_20260112` edit in `context_management`.

```python
import anthropic

client = anthropic.Anthropic()
messages = [{"role": "user", "content": "Help me build a website"}]
response = client.beta.messages.create(
    betas=["compact-2026-01-12"],
    model="claude-opus-5-6",
    max_tokens=16000,
    system=[
        {
            "type": "text",
            "text": "You are a helpful coding assistant...",
            "cache_control": {"type": "ephemeral"},
        }
    ],
    messages=messages,
    context_management={"edits": [{"type": "compact_20260112"}]},
)
```